`networkPolicy` in the Helm values of a Claude Enterprise MCP tunnel should be omitted unless you use the chart's egress policy. When you do use it, name your own MCP servers under `mcpServers`:

```yaml
networkPolicy:
  egress:
    enabled: true
    mcpServers:
      - {labels: {app: docs-mcp}, namespace: docs, port: 8080}
      - {cidr: 10.0.12.7/32, port: 9000}
```

Include the servers that run in the release's namespace. A default rule allows pods there, and the first `mcpServers` entry ends that rule.